**Q: I have a 700,000-word archive. By my old math it squeezes into the 1M context of Claude Opus 5.5. Still true?**

Expect it not to fit. Your estimate matches Claude models released before the current tokenizer, which fit about 750k words in 1M tokens.

A tokenizer is what splits text into tokens, and the current one arrived with Claude Opus 4.7. With it, 1M tokens corresponds to roughly 555k words, or about 2.5M Unicode characters. A 700,000-word archive is well beyond that figure, so plan to trim it or divide it across requests to Claude Opus 5.5.

Both word counts are approximations. When you size input, use about 555k words per million tokens for the current tokenizer and reserve 750k for models that predate it.